**Span nesting: your span, SDK span, API span (Anthropic C# SDK)**

Three kinds of OpenTelemetry span can appear in one trace of a Claude API call from C#: a span your application starts, the SDK span from the Anthropic C# SDK, and the API span from Claude API tracing. They nest in that order when the SDK is called from inside one of your own spans. Your span contains the SDK span, and the SDK span contains the API span, which links Claude API activity to your own traces.